**Q: Left an inline comment on my design in Claude Design. It's not showing on the page. Gone?**

Check the comments view first. Inline comments are the notes you leave on a design as one way of refining it, alongside chatting with Claude and editing on the canvas. Claude Design has a known limitation with comment persistence: every so often, an inline comment fails to appear on the page. A comment affected by this can still be read, because opening the comments view shows it. So before you retype your feedback, open that view and look for the comment there.